A review in the Claude Cookbook evaluator-optimizer example (December 2024) carries a short verdict, which the Python loop compares with `"PASS"`, and an explanation, which is passed to the generator on a retry. The verdict is PASS, NEEDS_IMPROVEMENT or FAIL and goes in the `<evaluation>` tag. The account of what needs improving and why goes after it in the `<feedback>` tag.

```text
<evaluation>PASS, NEEDS_IMPROVEMENT, or FAIL</evaluation>
<feedback>
What needs improvement and why.
</feedback>
```